Subscribers to a fantasy-football lineup advisor like reading why Claude benched a player, so the app prints the model's reasoning under each pick. After an upgrade from Claude Sonnet 4.6 to Claude Opus 5.6, the picks still arrive, but the reasoning area shows nothing. The developer has begun asking the model to repeat its logic in the answer as a workaround.

A setting covers this. Claude 4.7 and later models, Claude Opus 5.6 among them, return empty thinking text by default on the Claude API. Setting `display` to `"summarized"` makes the text appear. Any application that shows thinking to its users needs this when it moves to those models. The reasoning area must still cope with having nothing to show: these models reject `thinking.type` `"enabled"`, and under adaptive thinking a response may include no thinking block when the request does not call for one.